Now and then, a tile in Kwame's live cooking-class app fails to show a video, and he wants to know when to give up and when to try again. The video-rendering guide in the Zoom plugin for Claude offers a `safeAttachVideo` pattern for the Zoom Video SDK for Web that branches on `error.type`:

```javascript
async function safeAttachVideo(userId, quality) {
  try {
    const element = await stream.attachVideo(userId, quality);
    return element;
  } catch (error) {
    if (error.type === 'INVALID_OPERATION') {
      console.log('User video not available');
    } else if (error.type === 'INTERNAL_ERROR') {
      await new Promise(r => setTimeout(r, 1000));
      return stream.attachVideo(userId, quality);
    }
    return null;
  }
}
```

`INVALID_OPERATION` suggests the user may have stopped video or may not be in the session, so the function returns null. `INTERNAL_ERROR` signals an SDK internal error, so it pauses 1000 ms and retries once.